**I run a small café. VistaPrint's Claude marketplace listing covers food businesses like mine, right?**

It does. Food & Beverage is the first of the sectors that VistaPrint names in its Claude marketplace listing. The other two named groups are Health, Wellness and Beauty, and Retail. The list is open-ended: the wording runs "Whether your business is Food & Beverage, Health, Wellness and Beauty, Retail, or something else," so VistaPrint presents itself as serving businesses outside those three categories too. A café falls under a sector VistaPrint mentions by name, while a business in a different field is covered by the "something else" in VistaPrint's description.